Olu starts the rule-testing step of a compiler-tooling port, and Claude halts almost at once, reporting that a permissions file is absent. He expected it to create the file and carry on.

Halting is what the Claude Code Migration Kit's stress-test prompt, `prompts/03-stress-test.md`, tells Claude to do. Before any fan-out it checks `.claude/settings.json`, and it must never install or overwrite that file. The outcomes are:

- Missing: Claude stops and waits until Olu installs `templates/settings.json` or his explicit waiver is recorded in the deviation log.
- Present with deny rules for this migration's expensive commands, adapted per `templates/settings.README.md`: Claude proceeds silently.
- Present but lacking deny rules entirely, or unclear whether Olu sanctioned its contents: Claude halts and asks.

Olu installs the template himself, and the step can continue.